Planning a Go assistant for a climbing gym, a developer sketches four tools for Claude and must decide who runs the loop: the SDK or her own code. The Anthropic Go SDK recommends its beta tool runner, created with `client.Beta.Messages.NewToolRunner`, unless a specific need points elsewhere.

The reasons to choose a manual loop are a tool call that needs a person's approval first, custom logging, and conditional execution. Async tools go further and require a manual loop, because the tool runner doesn't support them; they follow a dedicated async-tools pattern in place of the standard loop. The gym's tools read route grades, opening hours, class times and wall closures, with none of those needs, so the runner fits. Should approvals be added later, code on the runner can gate them in the tool's handler.